A helpdesk vendor has Claude summarize 50,000 closed tickets in a background job. The job has finished, and the developer needs to write each summary back onto the ticket it came from. The first idea is to guess the ticket by searching for matching words in the summary.

Claude's Message Batches API makes the guessing unnecessary. Every request in a batch is submitted with a `custom_id`, a label chosen by the developer, and each result carries that same label. Using something like `ticket-4821` ties the answer to its row. The TypeScript SDK reads results with `for await`:

```typescript
for await (const result of await client.messages.batches.results(
  messageBatch.id,
)) {
  console.log(result.custom_id, result.result.type);
}
```

Note the inner `await` on the `results` call. The `result.result.type` value tells the code what happened to that request before it tries to save anything.